`IZoomVideoSDK` is the main singleton object of the Zoom Video SDK for Windows, covering session creation, callbacks and features. The class list in the partner-built Zoom plugin (anthropics/knowledge-work-plugins) groups it under "Core SDK" with four others. `IZoomVideoSDKSession` is the session information interface, `IZoomVideoSDKDelegate` carries event callbacks for session events, `IZoomVideoSDKUser` is the user object interface, and `IZoomVideoSDKUserHelper` is the user management helper.